Cogent, a cybersecurity startup, evaluated multiple model providers using internal security-focused benchmarks and selected Claude Opus and Haiku models for production deployment. Its case study on claude.com says the decisive factor was performance on complex, multi-step agentic workflows, in which an agent works through a task over many steps. In Cogent's evaluation, Claude maintained coherence and instruction-following in workflows involving 10-15 sequential tool calls, where alternatives lost context.